Before his team adopts an AI workflow for writing trial protocols, a clinical operations manager wants to know exactly what happens in the first session and what it leaves behind.

In Anthropic's anthropics/healthcare repository, the clinical-trial-protocol skill begins with the Clinical Trial Initialization Skill, which performs four jobs:

1. It collects essential information about the intervention, a device or a drug, from the user.
2. It creates a unique intervention identifier for file management, for example turning "CardioSync Pacemaker" into `cardiosync-pacemaker`.
3. It writes the intervention metadata to a JSON waypoint file, `waypoints/intervention_metadata.json`. A waypoint file is a saved record that later steps read.
4. It confirms readiness to begin protocol development.

The manager can therefore expect the first session to end with a saved description of the product and a confirmation that drafting can start. Endpoints and sample sizes come in later steps.